The Claude Academy prompt for vendor negotiation prep in Claude Cowork is run against a working folder that holds the current agreement, the renewal proposal, a usage export, and comparable quotes. It asks for a table of contract changes and a one-page brief:

```
Compare the current agreement to the renewal proposal and summarize every material change as a redline table (clause, current, proposed, our position). Then write the negotiation brief: our leverage, their likely pushback, three asks ranked by value, and the walk-away line. Keep it to one page I can take into the call.
```